Priya leads a small engineering team whose company runs on Google Cloud. Her developers have been piecing together how to build with Claude from scattered blog posts, and she wants one ordered syllabus to hand to everyone.

Claude Academy offers a course named "Claude with Google Cloud's Vertex AI" that fits this need. It has eight topic modules, listed in this order:

1. Accessing Claude with the API
2. Prompt evaluation
3. Prompt engineering techniques
4. Tool use with Claude
5. Retrieval Augmented Generation
6. Features of Claude
7. Model Context Protocol
8. Agents and workflows

The course starts with API access, including a lesson on Vertex AI setup, and its last topic module covers agents and workflows. Priya can find it among the courses on Claude Academy at academy.claude.com and assign the modules in sequence.